A school or district Claude for Teachers organization is a Claude Enterprise organization that the district owns and manages, with teachers as its members. Teachers don't create their own accounts for it. They sign in using their district login through single sign-on. After the district verifies its email domain, a district email address can no longer be used to create a new personal Claude account.